Priya runs observability for a logistics company, and her dashboards have shown no new traces from Claude workloads since the morning. She has been scrolling through collector logs by hand, trying to work out whether the export is still switched on and when it last got through.

The Claude API answers both questions with one read. The Retrieve a Telemetry Destination endpoint is `GET /v1/organizations/telemetry_destinations/{destination_id}`. A telemetry destination is an OpenTelemetry (OTLP/HTTP) endpoint that receives an organization's exported spans. The call returns that single destination's configuration, its state, and its most recent delivery results, so Priya sees the settings and the latest outcome side by side.

```bash
curl https://api.anthropic.com/v1/organizations/telemetry_destinations/$DESTINATION_ID \
    -H 'anthropic-version: 2026-10-21' \
    -H "Authorization: Bearer $ANTHROPIC_API_KEY"
```